**Backlog triage: four requests for an events company's Claude assistant**

An events company runs an assistant on the Claude API with `claude-sonnet-5`. Its developer sorts four feature requests, asking each time whether Agent Skills apply. Agent Skills are reusable packages of instructions and resources that load on demand.

**Request 1: "Reword this one invitation to sound less formal."**
Verdict: a prompt. Prompts are conversation-level instructions, and a one-off task needs nothing more.

**Request 2: "Produce sponsor slides and an attendee spreadsheet."**
Verdict: pre-built Skills. Anthropic provides them for PowerPoint, Excel, Word and PDF, and they are offered on the Claude API, on claude.ai and on some cloud platforms.

**Request 3: "Follow our venue-vetting procedure. Staff paste it into every chat."**
Verdict: a Skill of the company's own. Created once, it ends the repeated pasting. It hands the general-purpose assistant the workflow, context and best practices of a venue specialist.

The developer takes care with the `description` field in the Skill's YAML frontmatter, since the request is matched against it to decide whether the Skill triggers. It must cover what the Skill does and when to use it. A description for a `pdf-processing` Skill serves as the pattern: "Extract text and tables from PDF files, fill forms, merge documents." states the function, and "Use when working with PDF files or when the user mentions PDFs, forms, or document extraction." states the occasion.

**Request 4: "Vet three venues, compare costs in a workbook, and present the winner."**
Verdict: a combination. Skills compose, so the venue Skill, the Excel Skill and the PowerPoint Skill can be combined for this complex, multistep task.